Whether an MCP tunnel is archived can be read from one field of the `BetaOrganizationTunnel` object, the shape returned by the deprecated beta Archive Tunnel endpoint of the Claude Admin API. A `null` value means the tunnel has not been archived, while an RFC 3339 datetime string such as `2024-11-01T23:59:27.427722Z` gives the moment of archival. That field is `archived_at`. The time of the tunnel's creation, also written in RFC 3339 format, is found in `created_at`.